**Which identifier does application code track for a slow call?**

Application code ties a `tool_result` to its call through `tool_use_id`, as in this running result on the Claude Messages API:

```json
{ "type": "tool_result", "tool_use_id": "toolu_06", "status": "running", "content": "Build 3 started" }
```

A second, shorter label also exists with async tools. The API puts it in the text that it adds to results, for Claude alone. It isn't the call's `id`, so there is nothing for the application to send or parse. That label is the call's reference.